**My worker crashed mid-refresh and now that customer is stuck on hold**

*After a restart, `refresh_connection()` keeps raising `RefreshOnHoldError`. I assumed `force=True` would push through it.*

It won't, because the hold check runs before `force` is considered. Anthropic's Python sample for Linked billing (Claude Platform OAuth beta) marks the stored record before the refresh token leaves the process:

```python
held = replace(tokens, on_hold=True, hold_reason="lost")
save_tokens(connection_id, held)
```

`replace` comes from `dataclasses`, and `save_tokens()` writes to your secret store. If the process dies partway, that mark survives. Every later call that loads a record with `on_hold` set raises `RefreshOnHoldError` and sends nothing, forced or not. The crashed run may already have used the token, and a replaced refresh token sent again after 30 seconds ends the customer's connection.